**Q: New to the Claude API here. An old Java sample for Claude Sonnet 4.5 puts its JSON schema in `output_format`. Is that the right place on Claude Sonnet 5.6?**

No, that parameter is deprecated. On Claude Sonnet 5.6, `output_format` returns a 400 error unless the request carries the `structured-outputs-2025-11-13` beta header. Code from Claude Sonnet 4.5 or Claude Haiku 4.5 should move the value to `output_config.format`, which the Java SDK spells `outputConfig.format`.

The spelling differs by SDK language:

- Java and PHP: `outputConfig.format`
- C# and Go: `OutputConfig.Format`
- Ruby: `output_config.format_`, with a trailing underscore

While you're moving the schema, remove keywords that aren't part of JSON Schema, because most of them also return a 400 error with structured outputs on Claude Sonnet 5.6.